**Runbook: the hour after `terraform apply` on an EFS platform**

This runbook is for a platform, meaning a company that serves Claude to its own end customers from a Google Cloud project, setting up Enterprise Frontier Safeguards (EFS). EFS is in beta (Preview in Google Cloud's terms) and keeps retained prompts and responses in the platform's own Cloud Storage bucket. Once Terraform has created the buckets, two jobs come next.

**Job 1: make every bucket announce new files.** Pub/Sub notifications keep a Safety Case awaiting review, or a Safety Notice, from going unseen. Enable the service in the bucket's project, then create one notification per prefix on each bucket:

```bash
gcloud services enable pubsub.googleapis.com --project=BUCKET_PROJECT_ID

gcloud storage buckets notifications create gs://YOUR_BUCKET \
  --topic=efs-cases --event-types=OBJECT_FINALIZE \
  --object-prefix=review-cases/ --project=BUCKET_PROJECT_ID

gcloud storage buckets notifications create gs://YOUR_BUCKET \
  --topic=efs-cases --event-types=OBJECT_FINALIZE \
  --object-prefix=review-notices/ --project=BUCKET_PROJECT_ID
```

From then on, a file added or updated under either prefix produces a message on `efs-cases`. Turning those messages into alerts takes one more action: create a Pub/Sub subscription for your ticketing or on-call tool.

**Job 2: switch to admin access.** Registering a key and saving buckets are Admin API calls, yet an Admin API key from the Claude Console can't save buckets or keys. Use the `ant` CLI instead:

```bash
unset ANTHROPIC_API_KEY
ant auth login --profile admin --admin
export ANTHROPIC_AUTH_TOKEN=$(ant auth print-credentials \
  --profile admin --access-token)
```

Expect this token to expire, since it is short-lived. A 401 error on a later call is the cue to repeat the `export` command and then retry.